**Q: If I ask for something that breaks our brand rules, the Brand Voice plugin will just refuse, won't it?**

Refusal is not what the plugin's instructions call for. When a request conflicts with the brand guidelines, the brand-voice-enforcement skill in Tribe AI's Brand Voice plugin tells Claude to explain the conflict clearly, provide a recommendation, and offer three options: follow the guidelines strictly, adapt them for context, or override them. The skill's default is the middle path, which is to adapt the guidelines and explain the tradeoff involved.